Administrators who want to control Palo Alto Networks equipment with AI can find a plugin for that job in the Claude marketplace on claude.com. It targets two things, PA-Series firewalls and Panorama, and it is listed under the name PanOS MCP. The listing's own opening line reads: "Control Palo Alto Networks PA-Series firewalls and Panorama with AI."